**Q: I use Claude Code on a Claude subscription. Someone told me everybody needs `ENABLE_PROMPT_CACHING_1H` to get the one-hour cache. Do I?**

Not while you're within your plan's included usage. On a Claude subscription, Claude Code gives your own turns the 1-hour prompt cache TTL (time to live), along with some of the helper requests it makes beside them, without that variable being set.

That changes once you start drawing on usage credits: Claude Code then drops those turns to the 5-minute TTL. To keep the 1-hour cache on the main conversation while on usage credits, set the `promptCacheTtl` setting to `1h`. Cache writes with a 1-hour TTL are billed at a higher rate than 5-minute writes, so weigh that against the extra cache reads.